The Analytics API cost report (beta) returns Claude Enterprise spend grouped by project tag. It requires the Analytics API to be turned on and a key with the `read:analytics` scope. This request groups by the `cost_code` tag in daily buckets:

```
GET /v1/organizations/analytics/cost?starting_at=...&ending_at=...&time_bucket_width=1d&group_by[]=tags.claude_project[cost_code]&limit=1000
anthropic-version: 2026-10-21
anthropic-beta: analytics-usage-cost-2026-08-24
```

Daily buckets cover up to 31 days per call, which is enough for a full month.